**March 8, 2027 and Claude Desktop's Salesforce connection**

March 8, 2027 is the deadline for organizations whose Claude Desktop deployment still reaches Salesforce through the beta. On that date Salesforce retires the server those deployments point at. Admins can see whether the deadline applies to them by reading the URL of their managed MCP server entry, the configuration that tells Claude Desktop where Salesforce's hosted MCP server lives. The date concerns entries whose URL ends in `headless-360`, which is Salesforce's beta server.